"No reason given" appears under every security exception in a bookkeeping-software vendor's timeline view, although the admins remember typing explanations.

The view prints that text whenever `attestation.comment` is `null` in the Compliance API's Security posture results. That value has two meanings: no comment was saved, or the top-level `comments_status` is something other than `available`, such as `not_enabled`. In Python, with the parsed response in `posture` and one attestation object in `a`:

```python
if posture["comments_status"] != "available":
    note = "Comments not available"
else:
    note = a["comment"] or "No reason given"
```

A saved comment runs to at most 2,000 characters, so the layout should allow for long text. For ordering the timeline, `attested_at` holds the moment the attestation was made, in RFC 3339 and UTC. Parse it before sorting, because a time has either no fractional digits or six.